Connectors in Claude Cowork link Cowork to the systems a team already uses, so that it works with those systems directly. They are set up inside Cowork by navigating to Customize → Connectors. The user stays in control of permissions and access. NetSuite, Google Drive and Microsoft 365 are examples of connectors used for finance work such as month-end variance commentary.